The on-call engineer for a ski resort's guest chatbot wants a dashboard that charts why follow-up turns fail with a 404. The bot uses message threads, a beta feature of the Claude Messages API (header `message-threads-2026-08-12`) in which the server briefly holds the conversation and each continue request carries only new messages plus the previous response `id`.

The API won't supply that breakdown. When it can't continue a thread, it returns a 404 error whose `error.details.error_code` is `thread_not_found`, and nothing in the response explains the cause. The code is still worth logging, because it separates two failures that share a status: a request for a model that doesn't exist also comes back as a 404. The bot should inspect `error.details.error_code` first and replay the full conversation in a create request only for `thread_not_found`.